After an MCP server's skills or tools are denied in Claude Code, normal reads of that server's resources are still permitted. A rule like `mcp__docs` or `Skill(docs:pdf)` in `deny` leaves them untouched. Closing off those reads takes a different entry in `deny`:

```text
ReadMcpResourceTool
```

This entry is not limited to one server. Resource reads stop for all MCP servers, and any MCP skills you still allow lose access to their supporting files too.